**Can you check whether a thinking block repeats removed text?**

You can't. What's inside a `thinking` or `redacted_thinking` block from a Claude model with preserved thinking is neither readable nor editable, and each block may repeat a secret, personal data, or an injected instruction that you scrubbed from the messages. Delete every such block after the spot where the text first showed up; the Claude API conversation goes on minus that reasoning. Relying on `"drop_block"` alone doesn't achieve this, because those blocks would still be sitting in your saved history.